`work_secret` is the Python argument that hands a work item's per-session secret to `handle_item` in a Claude Managed Agents self-hosted worker. The worker uses that secret to mount the memory stores attached to the session. Always supply it: if it is missing, sessions that have memory stores fail at claim time. TypeScript and Go spell the option differently.

```text
Python:      work_secret=work.secret
TypeScript:  workSecret: work.secret
Go:          WorkSecret: item.Secret
```